**Q: I'm setting up token introspection for our MCP server. Can I reuse those credentials for the user login flow? Also, debugging is easier when I log whole requests and send the failure reason to the client.**

Keep client and server credentials separate. The credentials that your Model Context Protocol (MCP) server uses to call the authorization server's introspection endpoint shouldn't be used in end-user flows.

Whole requests need cleaning before they reach a log. Remove `Authorization` headers, tokens, authorization codes, and secrets.

As for failure reasons, return generic errors to clients and keep the details in your own logs. You can still debug from those logs, as long as the credentials are stripped out of them.